**Reviewing the history of an organization's request-signing keys**

Registering, rotating and permanently deleting signing keys each leave an entry in the compliance activity feed that Claude's Compliance API exposes at `GET /v1/compliance/activities`. A reviewer looking for a newly registered request-signing key should filter on `platform_signing_key_created`. Rotation of an in-memory signing key is found under `platform_signing_key_rotated`, and a key removed for good shows up as `platform_signing_key_deleted`.